**Q: If I close a matter in litigation-legal, the files are kept, correct? And how do matters get opened and updated before that point?**

Correct. In Anthropic's litigation-legal plugin (anthropics/claude-for-legal), closing a matter archives it out of the active portfolio; it is retained, not deleted. Three commands cover the lifecycle, with `[slug]` identifying the matter:

```
/litigation-legal:matter-intake
/litigation-legal:matter-update [slug]
/litigation-legal:matter-close [slug]
```

The intake command runs uniform intake, writes `matters/[slug]/` and appends to the log file `_log.yaml`. The update command appends a dated event to the matter's history and refreshes the log's `last_updated` field. The close command performs the archiving.